A comic-book lettering studio keeps a config file per series, and each file names a Claude model. The developer wants a pre-flight check that rejects a name the saved-assistant feature can't run on.

For Claude Managed Agents (beta, header `managed-agents-2026-04-01`), the agent's required `model` field is checked against these supported IDs, shown as a plain Python set:

```python
SUPPORTED = {
    # Fable
    "claude-fable-5-2", "claude-fable-5-1", "claude-fable-5",
    # Mythos
    "claude-mythos-5-2", "claude-mythos-5-1", "claude-mythos-5",
    "claude-mythos-preview",
    # Opus
    "claude-opus-5-6", "claude-opus-5-5", "claude-opus-5",
    "claude-opus-4-8", "claude-opus-4-7", "claude-opus-4-6",
    "claude-opus-4-5-20251101",
    # Sonnet
    "claude-sonnet-5-6", "claude-sonnet-5-5", "claude-sonnet-5",
    "claude-sonnet-4-6",
    # Haiku
    "claude-haiku-5-5", "claude-haiku-4-5-20251001",
}
```

That makes twenty models in five families. Two IDs carry a date suffix: `claude-opus-4-5-20251101` and `claude-haiku-4-5-20251001`. Because `model` may be either an ID string or an object, the studio's check should read the `id` key whenever a config file uses the object form, as in `{"id": "claude-opus-5-6", "effort": "high"}`.